A legal technology lead is tired of watching lawyers download files from one system only to upload them into another. She wants the team's tools to draw directly on the playbooks and research services they already pay for. Anthropic says the legal artifacts in Claude for Legal, its interactive tools for legal work, perform best when connected to the systems a team already uses. Legal professionals can ask Claude to tailor an artifact to their team and use connectors to bring in playbooks or research sources, so nobody uploads documents by hand. As of October 28, 2026, Anthropic had added more than 60 legal connectors since launching Claude for Legal, among them Bloomberg Law, Filevine, Ivo, Legora and Patlytics. Its legal directory holds the complete list.